During a cleanup, a fishing charter's backend developer gave the booking service behind the company's gateway a new name. Soon after, the trip agent canceled an outing without asking the captain, though cancellations had always waited for him.

The agent runs on Claude Managed Agents, in beta on Amazon Bedrock, and gets its MCP tools from an AgentCore Gateway. Tool names follow `<target>___<tool>`, the target being the service behind the gateway, so renaming it left the entries in the toolset's `configs` (C#, Go: `Configs`) matching nothing. No error flags that.

Two things can go wrong with an unmatched name. A tool meant to be disabled can stay enabled, and under the `auto` or `always_allow` permission policy a call meant to be held for approval can run without it. Compare the entry names with the gateway's tool list every time its targets or tools change.